**Q: If I pass a nested parameter normally and also put the same key in `extraBodyParams`, the PHP SDK deep-merges the two, right? I only want to add one inner field.**

It doesn't merge them. In the Anthropic PHP SDK, `extraBodyParams` is the `RequestOptions::with()` option for adding your own fields to the request body. When one of its keys matches a documented Claude API parameter, your extra value takes the place of that entire parameter, nested values included. To add a single inner field this way, the extra value has to contain the full structure you want sent.

Query parameters follow a separate rule: give each one a single home. Either pass it as a documented parameter of the method or list it in `extraQueryParams`, and avoid doing both.